Personal Microsoft accounts, which Claude's Microsoft 365 connector accepts on Free, Pro, Max and Ultra plans, use their own Microsoft applications. Those applications accept only personal accounts, and a tenant's applications and consent aren't involved. Each person consents for their own account, with no admin step. Microsoft Entra controls such as Conditional Access and app assignment don't apply.